To decide whether to accept a webhook request, a Zoom Team Chat chatbot recomputes the expected signature and compares it with the one it received in the `x-zm-signature` header. The string to hash joins `v0`, the timestamp and the serialized request body with colons. A request passes only on an exact match with `v0=${hash}`.

```javascript
const message = `v0:${timestamp}:${JSON.stringify(req.body)}`;
const hash = crypto.createHmac('sha256', SECRET_TOKEN)
  .update(message)
  .digest('hex');
return signature === `v0=${hash}`;
```

The Zoom plugin for Claude presents these lines in its Team Chat samples reference as the body of a function called `verifyWebhook`.